Following a conversation and auditing raw event order are different tasks, and the Claude Console session viewer (Developers and Admins only) has a view for each in Claude Managed Agents (beta). For thinking, tool calls with inputs and results, and streaming text grouped by model request, with filtering and JSON copy or download, use the transcript. For every raw event on the current thread in the order the server sent it, with JSON on selection, use the Inspector's Events tab.